Finished work and a quiet session are different things when a Claude Managed Agents (beta) agent uses workflow runs, the background executions of multi-agent programs that it writes. Two checks apply in order. First, match each run that you saw created with its ending event, `workflow_run.status_ended`. Second, wait for a later idle that you didn't trigger yourself: a `session.status_idle` whose `stop_reason` is `end_turn`. Both must hold. Interrupting the session adds a rule, because the only idle that qualifies afterward is one that follows the next `user.define_outcome` or `user.message` you send.